At a photo-print shop, orders come in through a web storefront, and the albums are then assembled in a layout program installed on a workstation. The shop's developer hopes one kind of automation can handle both halves.

Claude Platform has a tool for each. For the storefront, the browser use tool (`browser_toolset_20260801`) lets Claude work with a page in two ways. One is the page's structure: the accessibility tree, elements, forms, and tabs. The other is visual, through screenshots and viewport coordinates.

The layout program sits outside any webpage, so that step needs a whole desktop, and the computer use tool is the choice for it. Computer use operates through screenshots and coordinates alone. The developer assigns order handling to browser use, where structure is available, and album assembly to computer use.